**`DISABLE_TELEMETRY=1` and the key count in usage metrics**

`DISABLE_TELEMETRY=1` opts out of a count that Claude Code 2.1.359 added to its usage metrics on January 5, 2027. The count recorded how many API keys and private keys of each kind appeared in prompts and in what Claude reads. It never included the keys themselves. Its stated purpose was to learn how keys could be hidden from Claude without breaking your work.

```
DISABLE_TELEMETRY=1
```